A publisher of hobby manuals uses Claude Opus 5.5 to draft very long rewrites overnight. Some drafts need more than the 128K tokens that the synchronous Messages API allows, so the developer stitches several replies together and patches the seams by hand.

The Message Batches API offers a higher ceiling in beta. With the beta header `output-300k-2026-03-24`, Claude Opus 5.5 (`claude-opus-5-5`) supports up to 300k output tokens there. The developer submits the rewrites through the Message Batches API with that header, and drafts under 300k tokens no longer need stitching. Synchronous calls remain limited to 128K.

The header isn't exclusive to Opus 5.5. On the Message Batches API it also applies to Claude Opus 5, Claude Opus 4.8, Claude Opus 4.7, Claude Opus 4.6, Claude Sonnet 5.5, Claude Sonnet 5, Claude Sonnet 4.6, and Claude Haiku 5.5.